**`rbac_groups.members.list` and `.add` (Anthropic Python SDK)**

`client.organization.rbac_groups.members.list(rbac_group_id, **params)` reads the membership of an RBAC (role-based access control) group. It sends GET /v1/organizations/rbac_groups/{rbac_group_id}/members and returns `SyncPageCursor[RBACGroupMember]`. To extend the group, `.add(rbac_group_id, **params)` POSTs to that same path and returns an `RBACGroupMember`. Both Anthropic Python SDK methods take the group ID as their first argument.

```python
members = client.organization.rbac_groups.members.list(rbac_group_id)
new_member = client.organization.rbac_groups.members.add(rbac_group_id, **params)
```